Escalation-flagger, a skill in Anthropic's claude-for-legal commercial-legal plugin, has a rule for contract terms that the team's playbook doesn't address. Claude is told not to guess the threshold. It should ask the reviewing attorney whether this class of issue should escalate, and offer to record the answer in the practice profile at `~/.claude/plugins/config/claude-for-legal/commercial-legal/CLAUDE.md` so that future reviews are consistent.